The response of List project attachments (`GET /v1/compliance/apps/projects/{project_id}/attachments`) in the Claude Compliance API has three top-level fields:

- `data` is an array of attachments, each a `ProjectFile` (a binary file) or a `ProjectDoc` (a plain text document). It is sorted chronologically by `created_at`, and `id` breaks ties.
- `has_more` is a boolean that says whether more records exist.
- `next_page` is a string or null, and holds the token for requesting the next page.